Ngozi runs claims operations at an insurer, where her staff work through long, many-step file reviews. Before asking engineering for help, she wants to watch AI agents handle work like hers, since slides alone would not convince her.

Anthropic's on-demand webinar "Claude Code for Financial Services" on claude.com features live demonstrations of Claude Code and the Agent SDK powering real workflows. According to the webinar page, these range from SWE (software engineering) agents that accelerate development to compliance and claims agents that automate complex review processes. The claims agents are the part closest to Ngozi's work. Because the session is built for financial services engineering teams, she asks a developer to watch with her: the SWE agent demonstrations concern his job, and the compliance and claims demonstrations concern review work.